After Claude's code has finished filtering web search results inside code execution, the search result blocks that it consumed still appear in the Claude API response by default. That default is the value `"full"`. Developers can control how those blocks appear, provided that the consuming code execution call completed within the same response and the tool version is `web_search_20260318` or later. The web search tool parameter that does this is `response_inclusion`.